To bring an unlisted or unconnected tool into lead scoring, a business owner using Anthropic's Small Business plugin is offered `build-connector`. Its first stop is the connector directory; failing that, it connects through Zapier, and it never hand-builds against a raw API. A tool added this way becomes an optional connector bound by the existing approval gates, such as never sending email. The arrangement reflects how the `lead-triage` skill treats its named connectors: as tested paths rather than a limit.